**What's the quickest way to get Claude Code Action going on my repo, and do I need special rights?**

The easiest route is through Claude Code in the terminal. Open `claude` and run this command:

```
/install-github-app
```

It guides you through setting up the GitHub app and the required secrets. Two conditions apply. First, you must be a repository admin to install the GitHub app and add secrets. Second, this quickstart method for Claude Code Action is only available to direct Anthropic API users.